Whether members of a Claude organization may share product feedback with Anthropic is an organization setting, and changes to it show up in the Compliance API activity feed at `GET /v1/compliance/activities`. The before and after values are optional booleans that may be null. An organization that had not set the option before will show a null `previous_value` on the entry. Inside a `ClaudeOrganizationSettingsUpdated` activity, that entry has the type `product_feedback_enabled`.